**How many distinct vault failures should my tests cover?** I'm writing fixtures for code that touches vaults from a `limited` cloud sandbox in Claude Managed Agents (beta).

**Answer:** The Claude API has four vault-related restriction messages, identified by how they start:

- 400, validating an `mcp_oauth` credential: `Requests sent from a sandbox with restricted network access are not allowed to validate a credential.`
- 403, another organization owns the key: `The organization that sent this request is not allowed from this sandbox.`
- 403, disallowed `auth` contents in a credential request: `Requests sent from a sandbox with restricted network access are not allowed to set`
- 403, creating or updating a vault or vault credential: `Requests sent from a sandbox with restricted network access are not allowed to use this endpoint.`

All four mean the call belongs outside the sandbox.